IAM policies and SigV4 signing code written for Amazon Bedrock refer to `bedrock` (the `bedrock-runtime` integration) or `bedrock-mantle` (the integration of the same name). For Claude Platform on AWS, a single string replaces either value as the signing service name and as the IAM action namespace, and two STS actions must be granted alongside it. The same string starts the hostname that serves Claude API `/v1/{endpoint}` paths: `aws-external-anthropic.{region}.api.aws`. That string is `aws-external-anthropic`.